Tomás, an Owner of his agency's Claude Enterprise organization, has been emailing colleagues a spreadsheet of questions about Claude, and few fill it in. Claude's surveys feature asks those questions inside the product. It is in beta for Enterprise plans and closed during the beta to organizations using customer-managed encryption keys (CMEK).

He builds one like this:

1. Go to Analytics > Surveys.
2. Click "New survey" in the upper right corner.
3. Give the survey a name.
4. Set the start and end dates.
5. Pick the audience: all members, or one or more groups.
6. Pick where it appears: Cowork, Chat, or both.
7. Review the questions, adding or removing any before it goes live.
8. Check the preview and the estimated reach panel.
9. Schedule the survey, or save it as a draft.